Greta manages a veterinary clinic's office and is scripting a cleanup of old appointment sheets in Google Drive. She assumes that removed files will sit in the bin for a second look.

With the obvious call they would not. In the Google Drive API v3, `DELETE /files/{fileId}` permanently deletes a file and bypasses the trash. The reference in the google-drive-api skill, from the google-drive plugin in anthropics/claude-tag-plugins, therefore says to prefer a metadata update that marks the file as trashed:

```
PATCH /files/{fileId}
Content-Type: application/json

{"trashed": true}
```

This puts the sheet in the trash, which matches what Greta expected. A separate call, `DELETE /files/trash`, empties the user's trash. The two DELETE paths look alike but differ in reach: one removes a single file named by its ID, and the other clears the trash of the user.